**Q: My cleanup script sometimes sends the same request twice. I believe removing a workspace from a federation rule in the Claude API is idempotent. Can you confirm?**

That's right. Removal through this endpoint is idempotent, meaning that repeating the request has the same effect as sending it once:

```
DELETE /v1/organizations/federation_rules/{federation_rule_id}/workspaces/{workspace_id}
```

When your script reads the `WorkspaceRemoveResponse` object that comes back, note what its `workspace_id` field holds: the tagged ID of the workspace named in the delete request. The same object also carries `federation_rule_id`, the tagged ID of the rule, and a `type` of `"federation_rule_workspace_deleted"`. Your script must authenticate with an OAuth access token that has the `org:admin` scope, because Admin API keys are not accepted.